The contracts-and-client-documents component belongs to Proposal & eSign Proposals, a Claude marketplace plugin made by Automations.app. It starts from proposal terms that have already been confirmed and turns them into drafts. According to the plugin's listing, those drafts can be for contracts, client documents, renewals, handoffs or changes.